When hunting for Zoom SDK log files on a Mac, the default place to look is `~/Library/Logs/ZoomSDK/`; on a Windows machine it is `%APPDATA%\ZoomSDK\`. Linux has no fixed path and defaults to the working directory. Mobile logs stay with the app: the files directory on Android and the Documents directory on iOS. These defaults come from the log locations table in "SDK Logs & Troubleshooting", a reference shipped with the Zoom plugin in Anthropic's knowledge-work-plugins repository.